**Q: Is there anywhere to trace what happened to a project after the Compliance API stops returning it?**

Yes, the Activity Feed. It continues to expose a project's lifecycle events after the project itself is gone, so you can reconcile a project 404 against recent `claude_project_created` or `claude_project_deleted` activities.

One gap matters when you interpret the results. If your organization's retention policy deleted the project, the feed records no `claude_project_deleted` activity for it. A creation event with no deletion event therefore doesn't show that the project survives. It doesn't show that the project is gone either, because the API doesn't return every project in the new projects experience, and such a project can 404 while it still exists.